The next upgrade or rewrite can start with a pattern already in place if a team codifies its modernization playbook as a reusable asset. Besides the updated code, a finished project leaves four things: an evidence trail covering each landed change, a promotion policy for reviewing changes that change management has accepted, a written certificate defining correctness, and the agentic workflow itself. Anthropic's forward deployed engineers make this point at the close of their September 2026 guide to AI-driven code modernization.